A portfolio report can cover the wrong time window without any sign of a problem. This happens when the report's parameters arrive with start and end dates pre-filled and those defaults are sent along unchanged: the run completes successfully, but for a period other than the one the work concerns. That hazard is described in `partials/rules/report-only-systems.md`, the file in Anthropic's Claude for Financial Advisors plugin that governs portfolio systems able to run reports but unable to return structured holdings.